# Questions about hash schemas in the Claude Ruby SDK

**Can I get schema-shaped JSON from Claude without defining a Ruby type?**
Yes. Structured outputs make Claude's reply follow a JSON schema, and `client.messages.create` takes that schema as an ordinary hash under `output_config`, then `format`, then `schema`, next to `type: "json_schema"`.

```ruby
client = Anthropic::Client.new

response = client.messages.create(
  model: Anthropic::Model::CLAUDE_OPUS_5_6,
  max_tokens: 1024,
  messages: [{
    role: "user",
    content: "Extract the key information from this email: " \
      "John Smith (john@example.com) is interested in our Enterprise plan " \
      "and wants to schedule a demo for next Tuesday at 2pm."
  }],
  output_config: {
    format: {
      type: "json_schema",
      schema: {
        type: "object",
        properties: {
          name: { type: "string" },
          email: { type: "string" },
          plan_interest: { type: "string" },
          demo_requested: { type: "boolean" }
        },
        required: ["name", "email", "plan_interest", "demo_requested"],
        additionalProperties: false
      }
    }
  }
)

contact = JSON.parse(response.content.find { it.type == :text }.text)
```

**What makes this schema a good template?**
Each property has a type (three strings and one boolean), every property is named in `required`, and `additionalProperties` is `false`. That last setting belongs on every object in a schema, nested ones included.

**What do I compare a block's type against?**
Compare it with the symbol `:text`. The matching block's `.text` holds the JSON as a string.

**Why is `contact[:email]` nil?**
`JSON.parse` returns string keys, even though the schema was written with symbols. For this email, `claude-opus-5-6` yields a hash like `{"name" => "John Smith", "email" => "john@example.com", "plan_interest" => "Enterprise", "demo_requested" => true}`, so the lookup is `contact["email"]`.

**What if my hash contains a schema feature that structured outputs don't support?**
The API returns a 400 error, so remove the feature before sending.